`org_security_control_attestation_updated` is the Compliance API Activity Feed activity type behind all five of Anthropic's sample Security posture attestation rules. The rules cover an accepted risk, a control attested as Failed, an editor outside an allowlist, a burst of changes by one person, and an attestation that ended automatically. Each query, run in a security information and event management (SIEM) system that stores the activities, opens with the same line:

```sql
type == "org_security_control_attestation_updated"
```